**What one request for a connector tells an administrator**

Who asked for a directory connector, and when? Those answers are in `actor` and `created_at`. Which connector was it? That is `directory_connector_id`. Where the request stands is `status`, while the decision, its time and its decider are `resolution_id`, `resolved_at` and `resolved_by`. An object label, `type`, completes the set. All eight fields appear on every entry in `data` returned by the Claude API's List Connector Request Requesters endpoint, `GET /v1/organizations/connector_requests/{directory_connector_id}/requesters`. It is a beta feature (header `anthropic-beta: ce-connectors-2026-09-16`) limited to Claude Enterprise, and it is unavailable where HIPAA readiness is enabled.